**Process of elimination: translating a manual in a single Claude API response**

A localization team wants one response of about 200,000 output tokens and writes its tooling in TypeScript. It narrows the Claude models in rounds.

**Round 1: the 64K models go.** Claude Opus 4.5 and Claude Haiku 4.5 have a maximum of 64K output tokens, half of the 128K that the other thinking models allow. Extended output, a beta that raises the maximum in batches, isn't available for either of them.

**Round 2: the models held at 128K go.** For Claude Opus 5.6, Claude Sonnet 5.6 and Claude Mythos Preview, the maximum is 128K and the beta is not available. Claude Fable 5, 5.1 and 5.2 and Claude Mythos 5, 5.1 and 5.2 share the 128K maximum and have no batches beta ceiling listed.

**Round 3: nine models remain.** Claude Opus 4.6, 4.7, 4.8, 5 and 5.5, Claude Sonnet 4.6, 5 and 5.5, and Claude Haiku 5.5 can reach 300K. Two conditions apply together: the request goes through batches, and it uses the extended output beta. Otherwise these models stop at 128K like the rest. The team picks Claude Sonnet 5.5.

**A side trip during prototyping.** An engineer tries one chapter as an ordinary non-streaming call with `max_tokens` at 30,000 and gets an `AnthropicError`. The number is far below the model's maximum. The TypeScript SDK refuses non-streaming requests above 21,333, a check that shows up as `ValueError` in Python and `ArgumentError` in Ruby. It belongs to the SDKs, not to the Claude API, and it applies only without streaming.